**Q: Am I right that in the single-agent-loop-kit support-desk example, the router is the agent that ends up as the one main loop?**

Yes. The audit of 2026-10-08, recorded in the support-desk example's `PLAN.md` in anthropics/single-agent-loop-kit, gave the router the verdict "main" with high confidence. Two reasons supported it: the router sees every request, and it already writes the final reply. The plan's wording is that "it becomes the single loop."

As evidence, the audit cited `app/orchestrator.py:65-92` and `router.md:3,25`. The router was the only agent to get "main"; the six specialist subagents (orders, shipping, returns, account, diagnostics and claims) received merge, fold, as-tool or keep verdicts.